**The four states of an organization invite in the Claude API**

Code that tracks invitations to an organization has four states to handle: pending, accepted, expired and deleted. The Claude API reports them as the lowercase strings `"pending"`, `"accepted"`, `"expired"` and `"deleted"`. Exactly one of these values appears in the `status` field of each `OrganizationInvite` object, which is the response type of `POST /v1/organizations/invites`, the endpoint that invites a user by email.